Upgrading from Claude Fable 5.1 to Claude Fable 5.2 is next on the list for a documentary-narration service that runs on Amazon Bedrock. The service depends on long narrations pausing and continuing across requests, which it does with Resumable Messages, the beta (header `resumption-2026-10-08`) that resumes a turn from a resumption token.

Changing only the model name would leave the supported list. Amazon Bedrock's list for this feature goes up to Claude Fable 5.1 and doesn't include Claude Fable 5.2. On AWS, two other routes list Claude Fable 5.2. One is Claude Platform on AWS. The other is Amazon Bedrock (bedrock-runtime), where the feature works through InvokeModel only, not Converse, and is unavailable in AWS GovCloud. The team can move to either route or stay on Amazon Bedrock with Claude Fable 5.1.